**If Modal scales to zero, is there anything left to clean up?**

I deployed the Claude Agent SDK agent using the Modal tier of the Claude Cookbook recipe "Hosting your agent", played with it for an afternoon, and I'm finished. Can I just walk away?

**Answer:** Modal does scale the sandbox down to zero whenever nothing is calling it, but the recipe still includes a teardown step so that you aren't billed for idle resources. Run this when you're done:

```bash
python hosting/modal/teardown.py
```

The script does two things. It terminates the sandbox, and it deletes the volume named `research-agent-sessions`. That volume is what the deployment mounts at `/data` to persist sessions, so run the teardown once you no longer need those conversations.